**New to Go here. Why does every Claude thinking example have an ampersand in it, and what type is `Thinking` really?**

In the Anthropic Go SDK, the `Thinking` field on `anthropic.MessageNewParams` has the type `anthropic.ThinkingConfigParamUnion`. A union is a struct where you fill in the one variant you want, and these variants are pointers, so you pass an address with `&`.

```go
adaptive := anthropic.ThinkingConfigAdaptiveParam{}
on := anthropic.ThinkingConfigParamUnion{OfAdaptive: &adaptive}

off := anthropic.ThinkingConfigParamUnion{OfDisabled: &anthropic.ThinkingConfigDisabledParam{}}
```

`on` selects adaptive thinking, in which Claude decides when and how much to reason. `off` switches thinking off, but only on models that permit it. Claude Opus 5.6, Claude Sonnet 5.6 and Claude Opus 5.5 don't: they answer `OfDisabled` with a 400. Claude Opus 5 accepts it only at effort `high` or lower.